**Q: Account connected, app installed, SSO done, clicked Check again. One repo still isn't in my Claude project's list. Where do I look next?**

Check what the Claude GitHub App has actually been granted. Open the app's installation on GitHub, which for a personal account is at github.com/settings/installations, and confirm that the repository is listed under **Repository access**.

The app is installed per repository, or for a whole GitHub organization if you give it all repositories, so an existing installation may not cover the one you're looking for. If the repository isn't listed there, grant it to the app. This check applies to Claude Projects, in public beta on Pro, Max, Ultra, Team, and Enterprise plans.